Agents can land in the wrong Claude Platform workspace when Terraform runs under a login for a different one, because the credential picks the workspace. After another configuration has created the target workspace, one option is to sign in to it under a new profile:

```
ant auth login --profile <new name> --workspace-id <id>
```

Run the Managed Agents configuration with that credential. Then have the beta Anthropic provider halt on a mismatch by putting the new workspace's ID in the provider block's `workspace_id` argument.